An analyst at a federal emergency services office hears that colleagues in other agencies are building with Claude and asks whether her field is covered too. Anthropic's April 2, 2025 announcement names it. The company said that federal agencies can use Claude on Google Cloud's Vertex AI across healthcare, law enforcement, finance, and emergency services, in environments authorized up to FedRAMP High, while maintaining compliance requirements for sensitive unclassified data. FedRAMP stands for the Federal Risk and Authorization Management Program, which standardizes security assessment for federal cloud services. The statement concerns sensitive unclassified data. To use it, her office would set up a Google Cloud environment with Assured Workloads configured for FedRAMP High and access Claude through the Vertex AI Model Garden.